A research computing administrator at a university is preparing the campus cluster for a genomics group that wants to run its pipelines there. He asks which container tool to set up for that kind of shared system.

For HPC (high-performance computing) systems, the installation guide of the nextflow-development skill in Anthropic's bio-research plugin sets up Singularity. It offers two ways to install it:

```bash
# Ubuntu/Debian
sudo apt-get install singularity-container

# Or via conda
conda install -c conda-forge singularity
```

On Ubuntu or Debian the package is named `singularity-container` and is installed with `sudo apt-get`. Through conda the package is named `singularity` and comes from the `conda-forge` channel. The administrator picks one of the two routes, and the guide follows the install with a step that configures a Singularity cache directory for Nextflow.